The effort parameter is the wrong tool for resizing replies from Claude Fable 5.2 or Claude Mythos 5.2. Although effort controls how many tokens Claude spends, on these two models it barely changes how long the replies are. The prompt is what changes reply length and tone, so a request for a briefer, longer or differently voiced answer belongs in the prompt text.